**Is compaction all-or-nothing?**

*I believed compaction always swallows the entire history. My editing tool needs the latest draft exchanges to reach Claude exactly as written.*

Neither kind of Claude API compaction forces that; both are in beta and both can leave recent turns verbatim. Compaction on demand has an option that keeps the last few turns word for word, so the summary covers only the older turns. Compaction at a token threshold, where the API compacts once input tokens reach your trigger, gets there differently: you pause after compaction and reinsert the recent turns. One difference matters on models with preserved thinking. On-demand kept turns can retain their thinking under certain conditions, while turns reinserted after threshold compaction do not.